**The critical-path check and nested commands in Claude Code**

The critical-path check in Claude Code inspects `rm` and `rmdir` commands before they run, looking for protected targets such as the filesystem root, your home directory and your working directory. It also looks inside four nested constructs: a subshell `(...)`, a brace group `{ ...; }`, command substitution with `$(...)` or backticks, and process substitution `<(...)`. Both of these commands are recognized as removals of the home directory:

```bash
(rm -rf ~)
echo "$(rm -rf ~)"
```

The check can miss some commands, so it doesn't replace an operating-system control such as sandboxing.